A benefits manager at a mid-sized employer is reading through vendor materials. Several staff members have asked for help losing weight, and she wants to know whether any option is something employees get through work and whether it offers more than an app with tips. Wondr Health, a North American digital health startup, fits that description. Its weight management program is behavior-based, and employees get it as part of their employer-sponsored benefits plan. The program has three parts working together: a structured curriculum, human coaches and accountability tools. That combination is meant to make lasting change possible for participants. Anthropic's case study on Wondr Health lists the company under the software industry, with AWS and Blank Metal as its partners.